**When the key policy leaves your workspace out**

A key policy that doesn't cover the workspace stops a customer-managed encryption key (CMEK) from attaching on Claude Platform on AWS. The fix depends on one question: does the policy list workspaces? If so, put the workspace into every one of those lists. If not, compare the workspace's ARN with the policy's `aws:SourceArn` condition and check that they match. That condition must stay in the policy.